**Need the exact IAM JSON that blocks batch jobs and uploads on a ZDR workspace in Claude Platform on AWS.**

This is the feature-lockdown policy for a workspace handling Zero Data Retention (ZDR) data:

```json
{
  "Version": "2012-10-17",
  "Statement": [
    {
      "Effect": "Deny",
      "Action": [
        "aws-external-anthropic:CreateBatchInference",
        "aws-external-anthropic:CreateFile"
      ],
      "Resource": "arn:aws:aws-external-anthropic:us-west-2:123456789012:workspace/wrkspc_01AbCdEf23GhIj"
    }
  ]
}
```

Replace the region, account ID and workspace ID in the ARN with your own. The region matches the one the workspace is bound to, and the `wrkspc_...` ID is the value you pass in the `anthropic-workspace-id` header. Because the policy contains only a Deny, attach it together with an Allow policy such as `AnthropicInferenceAccess`.